A nonprofit director who funds literacy programs wants to know what an AI tutoring company planned to do next with its model provider. Anthropic's case study of Super Teacher, an AI tutoring platform for elementary schools that uses Claude, said the company was collaborating with Anthropic to transform how AI serves education. Founder Tim Novikoff described his hope for that work: "We're looking forward to working with Anthropic to build an AI tutor that will fulfill the true promise of this technology—not just generating headlines, but delivering meaningful educational experiences that help every child succeed." His statement expressed an aim for the future at the time of the case study rather than a completed result.